**Canceled and failed requests in Analytics API counts**

A request that a user cancels, or one that ends in an error, still adds to an organization's request count in the Claude for Government Analytics API (beta), provided that it reached Claude. The count is therefore not a tally of successful completions alone. It appears in the `requests` field of each row. The web search figure in usage rows, by contrast, has a value of `0`; it is found at `server_tool_use.web_search_requests`.